**Does Anthropic's side resolve a tool approval by itself, or is that on me?**

*My Go app streams a Claude Managed Agents session, and I assumed approvals were handled server-side.*

They're on you. When a streamed event has `EvaluatedPermission` equal to `anthropic.BetaManagedAgentsAgentEvaluatedPermissionAsk`, a tool call has paused for your client's decision. Answer by sending an `OfUserToolConfirmation` event to the same session through the Go SDK's beta sessions API, then carry on reading the stream.

```go
for stream.Next() {
    current := stream.Current()
    if current.EvaluatedPermission == anthropic.BetaManagedAgentsAgentEvaluatedPermissionAsk {
        if _, err := client.Beta.Sessions.Events.Send(ctx, session.ID, anthropic.BetaSessionEventSendParams{
            Events: []anthropic.BetaManagedAgentsEventParamsUnion{{
                OfUserToolConfirmation: &anthropic.BetaManagedAgentsUserToolConfirmationEventParams{
                    ToolUseID: current.ID,
                    Result:    anthropic.BetaManagedAgentsUserToolConfirmationEventParamsResultDeny,
                },
            }},
        }); err != nil {
            panic(err)
        }
    }
}
```

This version denies everything, which suits an unattended run. Switch `Result` to the `...ResultAllow` constant when a person or your own rule approves the call.